**Q: A few people on my team keep asking for copies of their Claude chats. Do we really have to export the entire organization each time?**

No. A Claude organization can let users export their own chats with no organization-wide export involved. Either an Owner or a Primary Owner can enable it:

1. Go to Organization settings > Data and privacy.
2. Find the "Data management" section and turn on "Allow members to export their own data."

With the setting on, your teammates run their own exports from Settings > Privacy in Claude on the web or Claude Desktop. The full organization export remains a separate action that only Team and Enterprise Primary Owners can take.